`audience`, inside the `match` block of an Anthropic federation rule, is checked against the `aud` claim of the JWT-SVID (the signed SPIFFE identity token) that a workload presents for Claude API access. Set it to the audience that the spiffe-helper sidecar was configured to request. A SPIRE setup that fetches tokens for `https://api.anthropic.com` repeats that value in the rule:

```json
"match": {
  "subject_prefix": "spiffe://prod.example.com/ns/inference/sa/worker",
  "audience": "https://api.anthropic.com"
}
```